**Cleanup code that fires when a user only switches back to an old chat**

Samuel's agent application runs a hook, a piece of custom logic tied to a session event, whenever a session ends. The hook deletes scratch files and sends a "finished" notice. Users complain that the notice also arrives when they simply resume an earlier conversation, and Samuel has been guessing at the cause from timing.

Version 0.2.79 of the Claude Agent SDK for TypeScript added `'resume'` to the `ExitReason` type, which describes why a session ended. The value lets hooks distinguish session ends triggered by a resume from other endings.

On 0.2.79 or later, Samuel's hook can compare the exit reason with `'resume'`. When it matches, the hook skips the notice and leaves the scratch files alone, and for other reasons it runs the usual cleanup.